`multiagent` is an optional object passed to `agents.create()` in Claude Managed Agents. It sets the roster of agents that this agent may delegate to, and it also controls dynamic workflows, which are on unless disabled. The roster goes in `predefined_agents` under `subagents`. The object's shape is:

```
{
  type: "multiagent_20261001",
  subagents: {type: "enabled", predefined_agents: [...]},
  workflows: {type: "enabled"}
}
```